A developer who wants to see how a codebase is structured, follow its dependencies, judge what a change may affect, or bring back knowledge about a repository can do these things within Claude by linking Claude to a Graphify workspace. The plugin that makes this link is called Graphify, and its listing appears in the Claude Marketplace.